# Which event should you expect when a Claude Tag secret is replaced?

A Claude Tag Bundle can hold credentials, and the Activity Feed records their changes while the Compliance API is on. Most Claude Tag changes record identical events from claude.ai and from the Claude Tag API (beta, Claude Enterprise organizations only). Secret replacement is an exception, so choose what to search for by what did the replacing.

| What replaced the secret | What the feed records | Credential `id` |
| --- | --- | --- |
| A Claude Tag API request | `ccr_agent_proxy_credential_updated` | Unchanged |
| A person entering it in claude.ai | `ccr_agent_proxy_credential_rotated` | New |
| Sign-in or automatic renewal, `oauth2_authorization_code` credential | `ccr_agent_proxy_credential_rotated`, without a Bundle ID | Unchanged |
| Sign-in, `mcp_oauth` credential | One credential created, another deleted | The events name two credentials |

**If you search only for the rotated event,** you miss replacements made through the API and `mcp_oauth` sign-ins.

**If you filter by Bundle ID** (the `profile_id` field), you miss `oauth2_authorization_code` sign-ins and renewals, because those events have none.

**If you store credential IDs,** update them after a person enters a secret in claude.ai. The rotated event gives the old value in `previous_credential_id` and the new one in `credential_id`.

**If a person submits a credential for approval through a setup link in claude.ai,** watch for three further events. Submission records `ccr_agent_proxy_provisioning_link_submitted`, approval records `ccr_agent_proxy_provisioning_link_enabled`, and rejection records `ccr_agent_proxy_provisioning_credential_rejected`.

**If you hope to compare old and new secrets,** the feed can't supply them. Credential events and rule events (events for a domain entry, or for a credential's hosts and paths) never contain a secret. They also omit the text of path prefixes and path patterns.